Novo Nordisk, the Garvan Institute, and Benchling are the life sciences organizations that Anthropic's Claude Science product guide names as examples of users of the broader Claude product family. According to the guide, they use it for the document, regulatory, and enterprise work that surrounds the science. The family includes Claude Chat, Claude Cowork, Claude Code, Claude for Microsoft 365, the Claude Platform, and Claude Managed Agents.